**If we hook Brex up to Claude, admins are still supposed to keep oversight through permissions, correct?**

Yes, that matches what the Brex listing in the Claude marketplace claims. Its wording is: "Permission-based access ensures admin oversight while streamlining management." The listing presents permissions as doing two jobs at once: keeping administrators in a position to oversee use of the Brex connection, and making management simpler. The same listing describes finance teams monitoring compliance and running queries, and employees getting memo guidance, policy answers and status updates, with permission-based access as the stated means of admin oversight.